List Vault Projects and List Knowledge Sources are the two discovery tools of the Harvey MCP server, the integration that brings Harvey into Claude. The first lists the Vault projects that are available, and the second lists the available knowledge sources. Harvey's Claude marketplace listing gives their purpose as making sure "you always know what is available for access."